**Write first, acknowledge second for Zoom webhooks**

At-least-once delivery depends on Zoom retrying, and according to the Zoom plugin's example code a non-200 reply triggers that retry. So when the queue cannot accept an event, the handler answers with a 503:

```ts
return res.status(503).send('queue_unavailable');
```

The 200 acknowledgement is held back until the event has been published to `zoom.webhook.raw` as a durable write, and a request with a bad signature gets 401 `invalid_signature` without being queued. This ordering is how `ingestWebhook` works in the plugin's distributed meeting reference in anthropics/knowledge-work-plugins.